**The agent launched a run over the wrong folder**

Your agent in Claude Managed Agents (beta) has started a workflow run, an execution of a program it wrote to run many agents, and it's reviewing the wrong files. Interrupting won't end that run. An interrupt with no `session_thread_id`, or with the primary thread's ID, stops only the agent's turn. Tell the agent to stop the run by sending a `user.message`, then look for the run to end with `{"type": "stopped"}` as its `result`.